To compare writing quality, a stamp-collecting society's webmaster plans to have several Claude models each draft the same lengthy postal-history monograph. Every draft should be able to run past one request, so he needs to know which models qualify before choosing contestants.

Continuing one assistant turn across requests is the job of Resumable Messages, a Claude API beta that uses a resumption token and the header `resumption-2026-10-08`. It supports these models:

- Opus: `claude-opus-5-6`, `claude-opus-5-5`, `claude-opus-5`, `claude-opus-4-8`
- Sonnet: `claude-sonnet-5-6`, `claude-sonnet-5-5`, `claude-sonnet-5`
- Haiku: `claude-haiku-5-5`
- Fable: `claude-fable-5-2`, `claude-fable-5-1`, `claude-fable-5`
- Mythos: `claude-mythos-5-2`, `claude-mythos-5-1`, `claude-mythos-5`

A lineup of `claude-opus-5-6`, `claude-sonnet-5-6` and `claude-haiku-5-5` would work, as would any other pick from these fourteen IDs. The feature is intended for long responses like the monograph, and a short response might get no token.